Five minutes ago, Kwame, a finance analyst, asked Claude to post a weekly list of outstanding invoices. He cannot remember whether he wrote Thursday or Friday, and he does not want to wait a week to find out.

Claude Tag calls this kind of scheduled, recurring work a routine, and the routines in a channel can be listed at any point. Kwame has two ways to see them. He can ask in plain words:

```
@Claude what routines do you have set up in this channel?
```

Or he can send the short form:

```
@Claude !scheduled
```

The list lets him confirm that the new routine is set up as he intended. The same request also shows a teammate what is already scheduled in the channel.